The Python SDK's `users.list` call, found under `client.organization`, returns the members of a Claude Enterprise organization through the Admin API, with the newest members first. Each item exposes `id`, `email` and `role`. The client reads the Admin API key from the `ANTHROPIC_API_KEY` environment variable, and the key needs the `read:members` scope or the read-only `read:org_audit` scope.

```python
import anthropic

client = anthropic.Anthropic()

users = client.organization.users.list(limit=20)

for user in users:
    print(f"{user.id}: {user.email} ({user.role})")
```